**Is `$OUTPUT_DIR` one shared folder that fills up over a whole Claude code execution session?**

It isn't shared. Every `bash_code_execution` call, meaning every shell command Claude runs with the code execution tool, gets its own new, empty directory under that variable. A second command doesn't start with what the first one placed in its `$OUTPUT_DIR`.

Capture is per call as well. Once the command finishes, the files at the top level of that directory are captured and listed as `file_id` entries in the `content` list of that command's result, and you download them with the Files API. Only the top level counts, so a file at `$OUTPUT_DIR/chart.png` is returned and one at `$OUTPUT_DIR/plots/chart.png` is not. If several commands deliver files, collect IDs from each `bash_code_execution_result`.